**Briefing for Engineering Leads: How the LaunchDarkly Plugin Touches a Repository**

The LaunchDarkly plugin, available in the Claude plugin marketplace, supplies LaunchDarkly agent skills and MCP (Model Context Protocol) servers covering feature flag management, AgentControl, and metrics. Some of its skills edit a codebase or change how GitHub work is handled. This briefing covers four of them.

**SDK onboarding.** The `apply` skill sits under `sdk-install` and is followed by `run`. Its job is to install the LaunchDarkly SDK dependency (or a dual-SDK pair), configure env and secrets, add init at the entrypoint(s), and verify that the code compiles. The configuration of env and secrets is done with consent.

**Instrumentation.** An existing codebase can be instrumented with `built-in-metrics` so that LaunchDarkly records metrics for configs, which the plugin lets Claude create and update for a team's agents. Duration, tokens, success/error, and tool calls are the config metrics named in the skill's description.

**Flag cleanup.** Using the plugin's CodeControl skills, Claude audits a project to find stale or fully launched feature flags and removes finished ones from the code. The plugin's listing states that LaunchDarkly serves as the source of truth for this work so that production behavior doesn't change.

**GitHub automation.** Auto-flagging and auto-releasing on GitHub are turned on through the Release Autopilot skill. When a pull request wasn't classified, the same skill explains the reason.